**First week with the SDK. Could someone show me a minimal example of changing the model partway through a session and then undoing it?**

In the TypeScript Agent SDK, create the session in streaming input mode, then call `applyFlagSettings()` on the `Query` object that `query()` returns:

```typescript
import { query } from "@anthropic-ai/claude-agent-sdk";

const q = query({ prompt: messageStream });

// Override the model for the rest of the session
await q.applyFlagSettings({ model: "claude-opus-4-6" });

// Later: clear the override
await q.applyFlagSettings({ model: null });
```

Here `messageStream` is your stream of user messages. The first call overrides the model without restarting the query. The second clears the override, and the model resets to Claude Code's default model, even when a settings file sets `model`. Use `null` for clearing, since `undefined` has no effect.